Adaptive thinking, where Claude determines for each request whether to think and how much, has stable status on every platform listed here:

- Claude API
- Amazon Bedrock
- Amazon Bedrock (bedrock-runtime)
- Claude Platform on AWS
- Claude Models on Google Cloud (Anthropic managed)
- Claude Models on Google Cloud (Google managed)
- Microsoft Foundry

The feature is also eligible for zero data retention (ZDR). Restrictions on that eligibility apply to Covered Models.